A token for joining a Zoom Video SDK session records the app's SDK Key, the session to join, the user's role and the token's timing. According to the Zoom plugin for Claude in anthropics/knowledge-work-plugins, the key goes in `app_key` and the session name in `tpc`. The role goes in `role_type`, with 1 meaning host and 0 meaning participant. Issue time belongs in `iat` and expiry time in `exp`. A unique identifier for the user may be added, optionally, as `user_identity`.